An IT lead reading his company's draft statement worries that hours-long sessions full of job scripts will look odd to whoever reviews the traffic. A colleague also asks whether to list the outside lab that will make the proteins. The Binder Gauntlet guide, in Anthropic's anthropics/life-sciences repository, addresses both when explaining how to adapt its declared use case template.

On compute, it advises saying where it runs, for example in the organisation's own cloud tenant or on premises, and that the GPU steps are batch jobs there. This helps a reviewer understand why the traffic consists of long tool-driving sessions with job scripts going out and large result tables coming back.

On the outside lab, the guide says a contract research organisation that will express and assay the designs may be mentioned in the results paragraph, but it should not be named.